Mateo realizes that one of his background Claude Code tasks is rewriting the wrong module. An ordinary message to a working session would sit in its queue, and he wants the work halted now.

From agent view, the research-preview session list opened with `claude agents`, he selects the row, presses `Space` to open the peek panel, and sends this reply:

```text
/stop
```

A reply that is exactly `/stop` isn't delivered to the session. It stops the session at once, whether the session is working or waiting on him. The reply has to be that text alone for this to apply.

Shell jobs are the exception. When the row is a shell job, any reply, `/stop` included, goes to the command's terminal as typed input.